Mei leads a team at an insurance analytics startup whose Java service is still pinned to a 1.x release of the Anthropic Java SDK. Her roadmap calls for newer models, working with uploaded files, letting Claude run code, and connecting it to outside tool servers. She wants to know the earliest version that brings all of this.

The answer is 2.0.0, released 2025-05-22. It added the Claude 4 models, the Files API, the code execution tool and the MCP connector (MCP is the Model Context Protocol). On the client side, it also allowed some params to be provided positionally. Because 2.0.0 was a breaking release, with improved class names and reworked auto pagination, Mei schedules time for migrating her team's paging code along with the upgrade.